Seeing how Claude Tag spend is trending, where it is projected to land, and how individual Slack channels compare takes only permission to view the Analytics dashboard. Those figures appear on the analytics page at `claude.ai/analytics/claude-tag`. Because that page has no controls, adjusting a spend limit means going elsewhere: an admin does it on the usage page at `claude.ai/admin-settings/usage/claude-tag`.